**Lost the create response. Can I still attach?**

*I closed the window where I created a Claude Managed Agents session and never saved the output. Does `ant beta:sessions connect` accept something else, such as the agent's name?*

What the command takes is the ID of a session in your workspace, but the create response is only one of three places to copy that ID from. You can also get it from the Claude Console or from the `ant` CLI's own session list:

```bash
ant beta:sessions list
```

Then pass the ID you found as the argument, as in this example:

```bash
ant beta:sessions connect sesn_011CZkZAtmR3yMPDzynEDxu7
```

The connect command needs `ant` version 1.32.0 or later.